**My agent only needs to take screenshots and click. Is there a lighter path to desktop control with Claude than building every action?**

Yes. In the Claude Python and TypeScript SDKs, the computer use tool has a beta class, `BetaAbstractComputerToolset20260801`. You subclass it and write one method per tool, such as `screenshot` and `left_click`. Of the 17 tools, those you implement are on by default, and those you skip are sent to the API as disabled, so two methods make a valid driver.

Before writing any, look for a partner's driver, which is the recommended starting point. If you build your own, the `computer-toolset` folder of the claude-quickstarts repository has a minimal VNC example in Python and TypeScript. It isn't production code.